**A session refuses to start after an agent is built from database rows**

Priya builds a logistics assistant and creates each agent definition straight from a database record. One record holds a very large integer ID, and another points back to its own parent object. After she upgrades, the session refuses her options.

She has met a breaking change in version 0.3.327 of the Claude Agent SDK for TypeScript. That release changed `query()`, `startup()` and `prewarm()` to refuse options that can't be sent to Claude Code. An agent with a circular field, meaning an object that refers back to itself, is one example. An agent with a BigInt field is another.

The fix is to correct the option that is named in the refusal. For Priya, that means removing the circular reference and the BigInt value from the agent before she passes it to any of the three functions.